A relationship manager remembers that a client's daughter just got married, has noticed many of the firm's clients raising the same worry lately, and expects a pointed question about fees. He is unsure which of these belongs where in his meeting notes.

The pre-meeting template in Anthropic's Claude for Financial Advisors plugin, the layout for client review prep, sorts them. Its Talking Points & Anticipated Questions section holds plain-English talking points; firm insights or trends, if available, covering firm-wide trending topics, sentiment and referral opportunities and kept separate from the household's own "what changed"; and likely client questions, each paired with suggested honest framing.

So the shared worry goes under firm insights and the fee question under likely questions. Personal and relationship talking points, such as the wedding, live in the Relationship Signals section and are not repeated in this one.